# How to review a draft from the quote-build skill

An estimator using the quote-build skill in Anthropic's Claude for Manufacturing plugin can check a draft against what the skill instructs Claude to deliver.

1. **Read it in the reply.** Every document should be printed there in full. A Word or Excel copy may be saved as well, never a `.txt` file, but a file cannot replace the reply, because a document only on disk has been neither seen nor checked.
2. **Confirm the format.** The customer quote is a controlled document and should use the plant's template captured during `onboarding`, never the house style.
3. **Check the contents.** Look for line items, prices, quantity breaks, lead time, validity period, terms, and the assumptions and exclusions list.
4. **Go through the four commercial terms.** Payment, freight, packaging and liability should match what the customer stated. Where the customer stated nothing, the plant's standard applies and the exclusions list names that assumption. A stated term that clashed with the plant's should be flagged. The skill calls this list the plant's protection when expectations later diverge.
5. **Look for dates and mismatches.** A volatile material price carries its date and a validity caveat. Older cost figures show when their work orders closed. Currency or unit differences between the RFQ (request for quote) and cost data are surfaced, not converted silently, and a date the shop cannot meet is never quoted quietly.
6. **Check spec sources.** Any intake-form spec without a source reference should be blocked, since an unsourced tolerance is an inference that would be priced and then bound into a contract.
7. **Expect a question about approval.** The approver's name is asked for, never taken from the account. Records passed to another skill are saved and summarised, not pasted as raw YAML.